**Logged links that don't match what was opened**

Arjun is testing the links that open screens in his shopping app, and Claude opens them in the iOS Simulator through Claude Desktop. In his telemetry backend, the links show `redacted` where the product IDs should be, so he suspects his collector is mangling them.

Claude Desktop does this itself. On `open_url` calls, Claude Code's OpenTelemetry event `claude_code.host.mobile_simulator.action` (Claude Code v2.1.213 or later) adds `sdk_host.url` and `sdk_host.url_scheme`. Claude Desktop removes any user name and password and replaces query values and the fragment with `redacted`. It keeps the host and path, and it can keep query parameter names. For a `file:` URL, or a URL with no host, it sends only the scheme.

To see unredacted URLs, Arjun sets `OTEL_LOG_TOOL_DETAILS=1` and reads the tool result event, which then includes the tool's arguments.